**Q: I have a research PDF and a couple of article links. If I hand them to the brainstorm-linkedin skill in Content Studio, it'll draft the LinkedIn post for me, right?**

No, it will give you ideas, and the drafting is a different skill's job. In TechWolf's Content Studio plugin, `brainstorm-linkedin` generates LinkedIn post ideas from external sources, meaning files, URLs and research. It is meant for cases where the user supplies material such as PDFs, URLs or articles in order to brainstorm topics, so your PDF and links are the right kind of input.

The skill's description on the Claude marketplace states that it is "NOT for writing or developing drafts." For the post itself, the plugin has `write-linkedin-post`, which covers writing, drafting, developing ideas into drafts and editing.